Hannelore maintains a C++ desktop program that a conference organizer uses on Windows, and it should react the moment the host sends attendees into their workshop groups. For the Zoom Windows Meeting SDK, the Zoom plugin's breakout rooms reference lays out the steps. The code includes `meeting_breakout_rooms_interface.h` and subclasses `IMeetingBreakoutRoomsEvent`, overriding `OnBreakoutRoomsStartedNotification(const wchar_t* stBID)` to handle rooms starting. It then gets an `IMeetingBreakoutRoomsController` from the meeting service with `GetBreakoutRoomsController(nullptr)` and registers the handler with `SetEvent()`. Hannelore puts her own reaction inside the overridden method, where the example prints the ID it receives.

```cpp
#include "meeting_breakout_rooms_interface.h"

class MyBreakoutRoomsEvent : public IMeetingBreakoutRoomsEvent {
public:
    void OnBreakoutRoomsStartedNotification(const wchar_t* stBID) override {
        // Handle breakout rooms started
        wprintf(L"Breakout rooms started: %s\n", stBID);
    }
};

IMeetingBreakoutRoomsController* pController = 
    pMeetingService->GetBreakoutRoomsController(nullptr);

pController->SetEvent(new MyBreakoutRoomsEvent());
```